**Anthropic C# SDK: downloaded a file from the Claude API, need it on disk. How?**

Open the response body as a stream with `ReadAsStream()`, then copy it to a file stream with `CopyToAsync`. `client.Files.Download` returns a binary response of type `HttpResponse`, which is what you read from:

```csharp
using System.IO;
using Anthropic;
using Anthropic.Models.Files;

AnthropicClient client = new();

FileDownloadParams parameters = new() { FileID = "file_011CNha8iCJcU1wXNR6q4V8w" };
var path = "/home/user/documents/report.pdf";

using var response = await client.Files.Download(parameters);
using var contentStream = await response.ReadAsStream();
using var fileStream = File.Open(path, FileMode.Create);
await contentStream.CopyToAsync(fileStream);
```

The destination doesn't have to be a file. Any .NET `Stream` can take the place of `fileStream` in the last line.